A panelist at an online conference is showing slides when his screen suddenly disappears for everyone, though he pressed nothing. Later the moderator changes who may present, and his app shows no sign of it. The event company's developer needs the app, built on the Zoom Video SDK for Web, to notice both.

`passively-stop-share` fires when the local user is forced to stop sharing, which the host may do. Its payload is a value of the `PassiveStopShareReason` enum. `share-privilege-change` fires when the host changes share settings, with the payload `{ privilege }`.

```javascript
client.on('passively-stop-share', (payload) => {
  console.log('Forced to stop sharing. Reason:', payload);
});

client.on('share-privilege-change', (payload) => {
  console.log('Share privilege:', payload.privilege);
});
```

In the first handler the payload itself is the reason. In the second, the value sits in the `privilege` field.